**Can the Carta Investors plugin pick up my firm's branding? What inputs and output formats?**

It can, through the carta-brand-extraction skill. As described in the Carta Investors listing on the Claude marketplace, the skill captures a firm's brand, which covers its colors, fonts, logo and imagery. For input, it uses the firm's website, a deck or PDF that the firm already has, or both kinds of material together. The captured elements are shown as a brand board, which can be produced in HTML, PDF, PPTX or React. The skill also saves the result to Carta.